**Q: How do I get a coherent view of a whole paginated MCP list, rather than cached pages from different moments?**

Start over from the top. The Model Context Protocol (MCP) 2026-07-28 specification says that clients requiring a consistent snapshot of the full list SHOULD re-fetch from the beginning, sending the list request (such as `tools/list` or `prompts/list`) without a cursor.

This differs from ordinary cache upkeep, where a client refreshes only the expired page using that page's cursor. Pages are cached independently, each with its own `ttlMs` freshness window, so a cache can hold pages received at different times. MCP offers no cross-page consistency guarantee, and data that changes between page fetches can show up as duplicates or gaps.